`tunnel.connectTokenSecret` is the Helm value that names the Kubernetes Secret holding the connect token for a Claude Enterprise MCP tunnel. If you store the token yourself and it leaks, replace it in this order:

1. Record the old name from `tunnel.connectTokenSecret`.
2. Create a new Secret that holds the new connect token.
3. Set `tunnel.connectTokenSecret` to the new name.
4. Apply the change.
5. Check which Secret the pods read.
6. Delete the old Secret.